# URL attributes on Claude request spans

`server.address`, `server.port`, `url.scheme`, `url.path`, `url.query` and `url.full` describe the URL on an OpenTelemetry span for a Claude API request. `server.address` is the host, such as `api.anthropic.com`. `server.port` is an int, falling back to the scheme's default port when the URL has none. `url.scheme` might be `https` and `url.path` might be `/v1/messages`. `url.query` keeps only query parameters that the endpoint defines and is absent without any. `url.full` is the request's URL. API spans for requests sent through a cloud platform, such as Claude Platform on AWS, omit `server.address`, `server.port` and `url.full`.